# Worked example: an S3 output folder for each Bedrock session

A team runs Managed Agents (beta) on Amazon Bedrock and wants every session's finished report to land in its own S3 folder. They add one entry to the `resources` array of the Create Session body. Its type is `s3_mount`, which mounts an S3 folder into the session's sandbox:

```json
{
  "type": "s3_mount",
  "s3_uri": "s3://acme-agents/outputs/{session_id}/",
  "region": "us-east-1",
  "mount_path": "/mnt/outputs",
  "mount_as": "read_write",
  "is_output": true,
  "description": "The finished claim report"
}
```

The 200 response assigns the session the ID `sesn_011CZkZAtmR3yMPDzynEDxu7` and returns the resource like this:

```json
{
  "id": "sesrsc_011CZkZB2nPq8yVxKdE4wQ1b",
  "created_at": "2026-03-15T10:00:00Z",
  "description": "The finished claim report",
  "instructions": null,
  "is_output": true,
  "mount_as": "read_write",
  "mount_path": "/mnt/outputs",
  "region": "us-east-1",
  "s3_uri": "s3://acme-agents/outputs/sesn_011CZkZAtmR3yMPDzynEDxu7/",
  "type": "s3_mount",
  "updated_at": "2026-03-15T10:00:00Z"
}
```

Comparing the two shows what the service did. The `{session_id}` template variable has been replaced by the real session ID, and the returned `s3_uri` ends in exactly one `/`. `mount_path` gives the folder's location inside the sandbox, and `region` is the AWS Region of the bucket. `is_output` is true, so this is where the agent writes finished work. `description` says what the folder holds. `instructions`, which would say how the agent should use the folder, is null because the request left it unset.

At the top level, this response has `"status": "idle"`, one of four possible values alongside `"rescheduling"`, `"running"` and `"terminated"`. A created session does not prove that the mount worked. With an `s3_mount` resource, a request with `initial_events` tries to start the sandbox without waiting for it, and a failed mount is reported through `session.error` events. Messages accepted in `initial_events` are kept if the sandbox does not start, so the team must not send them again.